**Delivering a plugin to members in Claude Desktop under Claude for Government**

When an agency on Claude for Government wants its members to have a plugin in Claude Desktop, an administrator uploads the plugin package in the admin portal and delivers it from there. No packages are delivered by default. The upload happens on the **Config** page, in the Integrations category, through the setting called **Plugins**, which covers Claude Desktop.